`InvokeModelWithResponseStream` responses from Amazon Bedrock need to reach Claude Code untouched. When Claude Code reports that a Bedrock streaming response has an unexpected content-type, configure the gateway to pass the `InvokeModelWithResponseStream` response body and its `Content-Type` header through unmodified. One common cause is an intermediary that re-emits the stream as server-sent events. Claude Code versions before v2.1.208 reported this misconfiguration differently: they buffered the whole response and then showed `API Error: Truncated event message received`.